To stop dropped requests during rollouts, the developer of a parking-permit assistant wrapped the server in a shell script that catches the stop signal and sleeps before passing it on.

A self-hosted Claude Managed Agents server has this behavior built in. `server.shutdown_delay` (`CMA_SERVER__SHUTDOWN_DELAY`) sets how long the server goes on serving after it receives a stop signal. The default is `0s`, meaning no delay, and the largest accepted value is `5m`. For the whole delay, the readiness probe answers `not_ready`, so anything that checks the probe can see the server is on its way out while requests are still being served.

```yaml
server:
  shutdown_delay: 20s
```

The value is a duration, written as a number with a unit such as `30s` or `5m`. With this in the settings file, the wrapper script is unnecessary.